Most of Devon's first graders cannot yet read a paragraph alone, and he wants to teach why people move to new places. The social studies guidance in Anthropic's `k12-lesson-plan-creation` skill, one of the agent skills included with Claude for Teachers, sets out how a K–2 lesson should be built for children like these. Background knowledge comes through a read-aloud or a class discussion, not independent reading. The sources are photographs, illustrations, artifacts and oral histories, and dense text is avoided. Analysis questions, the guided questions students answer about the sources, are discussed out loud before any writing happens. Vocabulary is capped at 4 words, each defined with visuals or gestures. A plan for Devon's class that follows this guidance might have the children talk through an old photograph together before picking up a pencil.